The **Unified HIPAA configuration** row on the **Organization settings > Data and privacy** page shows when a waiting period ends. After a Claude Enterprise organization applies the unified HIPAA configuration, the setting for handling PHI under a BAA, it should wait at least 1 hour before an Owner turns on Claude Code cloud sessions or Remote Control. While the hour runs, the row displays its end time. An organization that has Zero Data Retention for Claude Code sees **Cloud features aren't available yet** there instead, until Anthropic turns Zero Data Retention off.